**Buyer and seller messages in the commerce-agents merchant agent**

Buyer and seller messages reach the model as fenced material in the reference merchant agent of Anthropic's anthropics/commerce-agents repository, whose tool results come back inside `MERCHANT_FENCE`. A message of this kind may say that a change is approved, but it sets no approval mark. Under `require_host_approval`, which defaults to `True`, the marks are the ids in `MerchantSessionState.approved_change_ids`, and only host code writes them.